**Q: I run parallel tasks in Claude Code on the web, but my next piece of work is much longer. Do I have to juggle all those sessions myself?**

You don't have to. For a longer body of work in Claude Code on the web, create a project and let Claude coordinate the parallel sessions for you. The coordination across those sessions becomes Claude's job instead of yours.

Claude Code on the web is the browser version of Claude Code, found at claude.ai/code and needing no local setup. Along with running multiple tasks in parallel, it lets you start long-running tasks and check back when they're done. It is available on desktop browsers and in the Claude app for iOS and Android.